# How to lay out a Claude Code plugin using the default locations

Claude Code looks for each component type at a default location under the plugin root whenever the manifest doesn't point somewhere else. Follow these steps to build on those defaults.

1. **Decide on a manifest.** It is optional. If you want one, save it as `.claude-plugin/plugin.json`.
2. **Add skills.** Create `skills/` and give each skill its own `<name>/SKILL.md`. A plugin that is just one skill can place `SKILL.md` at its root; it loads as a single skill provided there is no `skills/` directory and no `skills` key. Flat Markdown command files go in `commands/`, though new plugins should prefer `skills/`.
3. **Add the content directories you need.** Agent Markdown files belong in `agents/`, where subfolders become part of the agent name. Output style Markdown files go in `output-styles/`, workflow `.js` files in `workflows/`, and theme JSON files in `themes/`.
4. **Add configuration files.** Hooks live in `hooks/hooks.json` and the monitors array in `monitors/monitors.json`. MCP server definitions go in `.mcp.json` and LSP server configurations in `.lsp.json`, both directly at the root.
5. **Move standing instructions into a skill.** Claude Code doesn't load a `CLAUDE.md` at the plugin root as context, and `claude plugin validate` warns if one is there.

```text
deploy-tools/
├── .claude-plugin/
│   └── plugin.json
├── skills/
│   └── deploy/
│       └── SKILL.md
├── agents/
│   └── reviewer.md
├── hooks/
│   └── hooks.json
├── monitors/
│   └── monitors.json
├── .mcp.json
└── .lsp.json
```